Song-request messages on a karaoke app are screened with a copy of Anthropic's Python function `moderate_message`, which calls the Claude API. The developer wants to explain each banned topic to Claude and wonders how much must be rewritten.

The change is in the category input. `moderate_message` accepts `unsafe_categories`, a collection of names. Its expanded sibling, `moderate_message_with_definitions`, accepts `unsafe_category_definitions`, a dict mapping every category to a detailed definition. Each function flattens its input into the string that goes in the prompt:

```python
# moderate_message(message, unsafe_categories)
unsafe_category_str = "\n".join(unsafe_categories)

# moderate_message_with_definitions(message, unsafe_category_definitions)
unsafe_category_str = "\n".join(
    f"{category}: {definition}"
    for category, definition in unsafe_category_definitions.items()
)
```

With the second form, Claude reads the category names together with their definitions. The karaoke developer turns the list into a dict, writes a definition for each key, and calls the new function.